Reviewing a draft deck the night before a meeting, a managing director looks at a table of six companies and cannot tell at a glance which column is the company being pitched. Every column looks the same.

This is the formatting principle for competitive landscape slides, which compare a subject company with its competitors, in the pitch-deck skill of the Pitch Agent plugin (Anthropic's anthropics/financial-services GitHub repository). Its content mapping reference, `slide-templates.md`, says the subject company should be visually distinguished from competitors. It gives four examples of how: bold text, a different background color, a border, or a position in the rightmost column.

The point returns among the slide's verification questions: "Is the subject company visually distinguished?" Since the reference also says to match the template's existing fonts and colors, the team can move the client to the rightmost column and bold it.